`permission_policy` takes an object rather than a bare string in Claude Managed Agents (beta header `managed-agents-2026-04-01`). The object has a `type` field, and it is written like this inside the `default_config` of the `agent_toolset_20260401` toolset:

```json
"permission_policy": { "type": "auto" }
```

Under `auto`, a tool call can pause until it is approved or refused. Two rules govern the answer. If the run is unattended, the safe reply is `deny`. Replying `allow` to every paused call is never appropriate.